**Base64 and URL images in Claude API messages**

Base64 and URL are the two ways to include an image in a Claude API message. With base64, the image's bytes are encoded as a text string and that string is placed in the message itself. With a URL, the message carries a link to the image instead. A base64 image uses a source whose `"type"` is `"base64"`, and each image can be at most 10MB, measured after base64 encoding.